One refused workspace ID is enough to stop the Claude API from creating an OpenTelemetry destination through `POST /v1/organizations/telemetry_destinations`. Duplicates are handled differently: sending the same `wrkspc_...` ID twice results in a single entry. A request can carry no more than 100 IDs, and a create request that sends none starts the destination with an empty list, as the body below does. The array these rules describe is `workspace_ids`, inside the `workspaces` object.

```json
{
  "endpoint_url": "https://gateway.example.com",
  "workspaces": { "type": "include" }
}
```